**Manifest version and add-in ID changes in Claude for M365**

The manifest version of Claude for M365 can be bumped without affecting stored data such as chat history. Issuing a new add-in ID to clear an Admin Center cache also leaves that data intact. Neither value takes part in the browser storage lookup, which depends only on the scheme, host, and port of the address the add-in is served from.